**A refusal is still a successful response with an `id`, so I can use it as `previous_message_id` like any other, right?**

Don't. When a reply on a Claude Messages API message thread (beta) has `stop_reason == "refusal"`, stop continuing that thread. Clear your stored response id and keep the turn out of your history. In Python, before you record anything:

```python
if reply.stop_reason == "refusal":
    previous_id = None
    return reply
```

With `previous_id` empty, the following turn goes out as a create request, `thread={"type": "create"}`, carrying the full conversation from your own copy. On that turn, omit the refused messages or rephrase them. One exception limits what you can omit: if the history ends with a pending `tool_use`, you still have to send a `tool_result` for it.